**An older note restricts a model pair to certain platforms**

A developer may come across a statement that one Claude model reads another's `thinking` blocks only on certain named platforms. That restriction no longer holds. Any platform offering both models, which includes Microsoft Foundry and Amazon Bedrock, supports the same cross-model reading. The account rules of preserved thinking are unaffected and still apply. Which model reads which is decided by the model check, whose behavior on a switch is uniform across platforms.